# Troubleshooting Claude pull request reviews on GitHub

These entries apply to repositories where Claude reviews pull requests (PRs), through the managed Code Review service or the claude-code-action.

**A PR met its approval requirement although no person approved it.**
Branch protection probably asks only for a number of approvals, and GitHub can count a bot's approving review toward that number. Separation of duties depends on a person approving. Require review from code owners, assign an owner to every path, and confirm that those owners are people. Then dismiss approvals when new commits are pushed, turn off bypass, and keep code owners' credentials away from agents.

**A PR merged with an Important finding still open.**
Findings do not block a PR by themselves, nor do they approve one; the code owner's approval is what branch protection requires. To gate merges on findings, a platform engineer can read the severity counts that the check run publishes as a machine-readable tally.

**The same mistake has been flagged again.**
On the second flag, add the correction to `CLAUDE.md` during that review. Because the review reads `CLAUDE.md`, the mistake is caught starting with the next PR. Watch also for the review flagging that a change has made `CLAUDE.md` out of date.

**Reviews are crowded with minor findings.**
Minor findings are labelled Nit, as opposed to Important, and they are handled in the tech lead's monthly tuning. The tech lead rates findings so the reviewer improves and caps Nit volume in `REVIEW.md`, the review policy at the repo root. Generated paths and anything CI already enforces are excluded from review.